A document arrives at Alter Domus in a layout the operations team has never handled, and a specialist asks whether she has to wait for a developer to write something for it. She does not. In the company's Claude-powered document processing engine, each document type has a Blueprint that defines what to extract and how to validate it, and the operations teams own those Blueprints. According to Anthropic's case study, they tune classification and extraction for the documents they know best, without writing code or waiting on engineering. A Blueprint that one team builds is shared with the rest. A new document format is therefore a configuration change rather than a script to write and maintain.